**Flexport (Claude marketplace plugin)**

Flexport has a plugin listing in the Claude marketplace at claude.com/marketplace/plugins/flexport. The page offers an "Add to Claude" link and carries the tagline "Make global trade so easy that there will be more of it." Beneath the tagline, the listing describes the plugin's logistics and freight functions and names the 16 tools that it includes.